**Safe to cache Access Transparency log tiles?**

Full tiles are safe to cache, and partial ones are not. A tile is a block of hashes that the Compliance API serves from the transparency log (beta) at `GET /v1/compliance/transparency_log/tile/{level}/{index}`.

A full tile never changes, and it arrives with this header:

```
Cache-Control: private, max-age=604800, immutable
```

A partial tile, requested with the `.p/{width}` suffix, gets replaced as the tree grows, so its header forbids storing it:

```
Cache-Control: private, no-store
```

Entry bundles at `GET /v1/compliance/transparency_log/tile/entries/{index}` follow the same caching rules.